The `k12-check-for-understanding` skill, from Anthropic's `anthropics/k12-teacher-skills` repository, shows the voice it wants in a teacher guide by contrasting two sentences. "Students can locate a non-unit fraction on a number line by counting the total number of equal parts (denominator)…" counts as a teacher's note. "Reveal whether a student can coordinate both parts of locating…" instead describes the design of the check, which is the assessment-spec style Claude is told to avoid in the guide's prose fields.